**How do I put a new domain on a Claude Tag bundle with the Anthropic Python SDK?**

Call `create` on the beta resource `client.beta.organization.claude_tag.bundles.domains`. Its signature is `create(bundle_id, **params)`, so the bundle's ID leads and the request parameters follow.

```python
domain = client.beta.organization.claude_tag.bundles.domains.create(bundle_id, **params)
```

Under the hood this is POST /v1/organizations/claude_tag/bundles/{bundle_id}/domains, and the SDK returns the result as a `BetaClaudeTagBundleDomain`. Creating is one of five operations on bundle domains. The full set of methods is `create`, `retrieve`, `update`, `list` and `delete`.